# Troubleshooting: imported memories are missing in Claude (legacy memory experience)

This entry covers the legacy memory experience in Claude, identified by Memory appearing in Settings > Capabilities, or by a "Generate memory from chat history" setting in the updated Settings layout.

**Symptom:** You imported memory from another AI provider, and Claude doesn't seem to know some of it.

**The update hasn't appeared yet.** On the legacy experience, updated memory shows up within 24 hours after the import completes.

**You haven't checked what was stored.** Claude pulls key information out of the pasted text and keeps it as individual memory edits. Click "Manage edits" to review them. The "See what Claude learned about you" button offers another check: it opens a new conversation with the prompt "I updated my memory. What did you learn about me?"

**The missing details are personal.** Claude's memory is designed to focus on work-related topics so that Claude is a more effective collaborator. Imported personal details unrelated to work may not be retained.

**The import didn't fully take.** Memory imports are experimental and under active development, and Claude may not always incorporate imported memories successfully.

**Fix:** Add the specific information yourself as an edit. Go to Settings > Your Claude and select "Open" or "Manage" next to Claude's memory. In the older Settings layout, go to Settings > Capabilities and click "View and manage memory."